A print shop's developer runs a Python agent that prepares job files. When the shop's maintenance window starts, he wants the agent to stop what it is doing and tell the operator why.

A Claude Agent SDK hook, a callback that runs on an agent event, can do both through top-level fields of the object it returns. `systemMessage` shows the user a message. `continue` set to `false` ends the current turn, and in Python the field is spelled `continue_`. With his own `in_maintenance_window` function, the callback looks like this:

```python
async def pause_for_maintenance(input_data, tool_use_id, context):
    if in_maintenance_window():
        return {
            "systemMessage": "Maintenance window has started.",
            "continue_": False,
        }
    return {}
```

These fields sit at the top level, outside `hookSpecificOutput`, which controls the current operation. They are accepted on every event, but some events discard them or deliver them elsewhere, so he checks how his chosen event treats them.